Adaptive reasoning in Claude Code makes thinking optional at each step. Claude can answer routine prompts faster and save deeper thinking for the steps that benefit from it. Extended thinking is the reasoning Claude emits before it responds, and on models that support adaptive reasoning, such as Opus 4.7 and later or Sonnet 5 and later, the effort level is the main control over how much of it happens.